A missing password does not block automated Zoom user creation in the Zoom plugin's example code (anthropics/knowledge-work-plugins). The code generates one from Node's `crypto.randomBytes(16).toString('base64')` followed by the suffix `'!Aa1'`, and it assumes a Licensed account, type 2, when no type is passed:

```javascript
type: userInfo.type || 2,  // 2=Licensed (required for autoCreate)
password: userInfo.password || generateSecurePassword()
```

The function applying these defaults sends `action: 'autoCreate'` and is called `createUserAutoActivate`.